**Q: I manage an engineering team, and honestly a lot of my week goes to writing release notes and getting ready for meetings. Does LaunchNotes' Graph do anything about either of those?**

According to Anthropic's LaunchNotes case study, it addresses both. Graph, the developer productivity product LaunchNotes built on Claude in Amazon Bedrock, generates customized, up-to-date release notes in seconds, and the case study also lists technical docs among what it produces in seconds. For meetings, Graph provides shared context for the team without manual preparation. The product works from data in GitHub, Jira, and Linear combined with Claude's analysis. These capabilities are the ones the case study reports for teams using Graph.